**Two of us disagree. I say to deploy the EFS storage resources wherever the setup file's header says, and my teammate says to follow what we typed into the Console. Who's right?**

Your teammate is. When you set up customer-owned storage on Amazon S3 for Enterprise Frontier Safeguards (EFS, in beta), the AWS region you entered in the Claude Console's **Connect storage** dialog is the one that counts. The header of the setup file can name some other region, and you should disregard it when it does.

If you entered `eu-west-1` in the dialog, for instance, everything gets created in `eu-west-1`, the bucket and its KMS key included. Settle this before anyone deploys, because a bucket's region can't be changed later.